# How to Prepare Headless Linux for the Zoom Video SDK

These steps follow the Zoom plugin's Linux troubleshooting guide in the anthropics/knowledge-work-plugins repository. The first three address the conditions under which `sdk->initialize(initParams)` returns error code 7, Invalid_Parameter.

1. **Set the domain with its protocol.** The value must be `"https://zoom.us"`. Plain `"zoom.us"` causes error 7.

2. **Run PulseAudio.** Headless Linux requires it, and initialization returns error 7 when it is not running. PulseAudio also explains a later symptom: when no audio callbacks arrive, the guide gives unconfigured PulseAudio as the cause.

3. **Create `~/.config/zoomus.conf`.** A missing file is the third cause of error 7. It must exist with this content:

```
[General]
system.audio.type=default
```

4. **Choose heap memory mode for video.** Apps that crash with large video frames should set the raw video data memory mode in the initialization parameters:

```cpp
init_params.videoRawDataMemoryMode = ZoomVideoSDKRawDataMemoryModeHeap;
```

5. **Attach virtual audio.** For audio on headless Linux, the guide's solution is a virtual speaker and a virtual microphone, both assigned on the session context:

```cpp
session_context.virtualAudioSpeaker = new VirtualSpeaker();
session_context.virtualAudioMic = new VirtualMic();
```

The steps touch different places. The heap setting goes on `init_params`, the virtual audio devices go on `session_context`, and PulseAudio and `zoomus.conf` belong to the machine rather than the code. Because error 7 has three possible causes and the code alone does not say which one applies, an app that still fails to initialize needs the domain, PulseAudio and the configuration file each checked.